Months ago, a backend developer named Tomás gave Claude access to his team's API repository in their project channel. The channel has since been shared with an integration partner, and he wonders whether Claude can still read the code and whether the partner's engineers can ask about it.

In Claude Tag, that access came through a bundle, which carries connectors and repositories for Claude to use. In a Slack Connect channel (shared with another company) where Claude answers, a bundle attached directly to the channel applies. It doesn't matter whether it was attached before or after the sharing, or who attached it. The exception is a bundle set to apply only in channels with guests.

Once a bundle applies, Claude can use its connectors and repositories for anyone it answers in the channel, so the partner's engineers can have Claude draw on that repository too.